**Once Anthropic auto-disables a Managed Agents webhook endpoint, is it dead for good? And how would I tell what I did wrong?**

It is recoverable. All three auto-disable triggers in Claude Managed Agents can be reversed from the Console, where endpoints live under **Manage -> Webhooks**. There is no programmatic endpoint-management API yet. The endpoint's `disabled_reason` names the cause:

- `auto-disabled: endpoint URL returned a redirect (3xx)`
- `auto-disabled: endpoint URL resolved to an invalid address`
- `auto-disabled after sustained delivery failures`

The first points to a redirect, the second to a non-public IP at connect time, and the third to a long run of continuous failures. Re-enabling restores future deliveries only. Events emitted during the disabled period are not replayed, so list or fetch your resources to catch up.